The team behind a museum audio-guide app keeps its experiments in a separate Claude Platform workspace. A developer installed the Helm chart for MCP tunnels (research preview) with programmatic access, left `tunnel.id` blank, and found the new tunnel in the organization's default workspace.

An empty `tunnel.id` tells the chart's setup component to create a tunnel during install. It does so in the workspace that the Workload Identity Federation rule targets, which is the default one unless `api.wif.workspaceId` is set. To target another workspace, she adds the rule's service account to it and names it in `values.yaml`:

```yaml
api:
  wif:
    federationRuleId: "fdrl_..."
    organizationId: "00000000-0000-0000-0000-000000000000"
    workspaceId: "wrkspc_..."

tunnel:
  id: ""
```

The membership matters because the Tunnels API authorizes against the service account's workspace memberships. The setup component records the created tunnel's ID and domain in the `mcp-tunnel` Kubernetes Secret.